**Which archive and directory do I build the filesync image from?**

*I have several release archives of self-hosted Claude Managed Agents on my laptop. To get file copying (part of the preview Files API) on our Kubernetes sandboxes, should I grab the newest one?*

Pick the archive for the release that you're currently running, and work from its top directory. Set `$REGISTRY`, `$TAG` and `$PLATFORM` to match how you built the deployment's other images, then run:

```bash
docker buildx build --platform "$PLATFORM" -f kubernetes/filesync/Dockerfile -t "$REGISTRY/cma-filesync:$TAG" --push .
```

That single command builds and pushes `cma-filesync`, the image for the extra container that copies files in and out of each sandbox pod. Repeat the build from the new archive at every upgrade, since sandbox pods can't start without the image.